**Worked example: a nightly scheduled Cowork task on a Mac**

An operations team in a third-party (3P) deployment runs a scheduled Cowork task each night that pulls tickets through a plugin's remote MCP server and writes a summary. `autoModeEnabled` is `true`. Four changes in Claude Desktop v6.28899.2 (2026-11-19) affected it.

Before the update, the task was cut off at 100 turns. The release raised the limit for scheduled Cowork tasks to 10,000 turns so that long tasks could finish. A task stuck in a loop could therefore use far more tokens on the provider, so the administrator set `inferenceMaxTokensPerWindow` together with `inferenceTokenWindowHours` to stop a runaway, knowing that cached tokens don't count toward that limit.

The task owner then chose "Allow for all tasks" for the ticket tools, a choice the release added in Chat and in Cowork's Manually approve mode. It covered the unattended run because `mcpScheduledTaskApprovalLifetimeDays` wasn't set. Had the organization set `mcpPersistentAlwaysAllowEnabled` to `false`, the choice would have been off.

Later, working in Auto mode, the owner asked Claude to move the schedule. On macOS and Linux, Auto mode's safety check decided that change in place of an approval card, as it did for saving a skill or requesting a folder. Folders outside `allowedWorkspaceFolders` were still refused. A colleague on Windows still saw the card.

One night a single reply's tool results overfilled the context window and the run ended with "Prompt is too long". The release had improved recovery in Cowork, Chat and Code, where Claude compacted without the largest results and continued, or the next message worked. Scheduled tasks, very large PDFs and some gateways could still end the session.